**Q: Once I've installed `@zoom/meetingsdk-react-native`, I can skip all the native iOS and Android configuration, can't I? That's the point of a wrapper.**

You can't skip it. The `zoom-meeting-sdk-react-native` skill, from the partner-built Zoom plugin in anthropics/knowledge-work-plugins, puts this first among its critical notes: "You still need native iOS/Android Meeting SDK dependencies configured."

Each platform has its own guide in the skill. The iOS guide, `references/ios-setup.md`, deals with the Podfile and with optional ReplayKit/app group fields. The Android guide, `references/android-setup.md`, deals with the Gradle dependency and options mapping. A general setup guide, `examples/setup-guide.md`, covers installing the package and the platform requirements.